To decide where a founder's time should go, one approach is to list the work only the founder should do, which could cover product narrative decisions, board relationships, enterprise deals and founder-to-founder conversations. Whatever falls outside the list becomes a candidate to delegate or to automate with Claude Cowork. Anthropic recommends drawing it up with Claude in "The Founder's Playbook: Building an AI-Native Startup," which says founders at the Scale stage can use Claude, Claude Code and Claude Cowork to go on scaling the way they built.